**Q: Checking my notes: when Anthropic announced Claude's authorizations on Vertex AI in April 2025, IL5 was still a future goal rather than something granted. Do I have that right?**

You do. The authorizations Anthropic announced on April 2, 2025 for Claude on Google Cloud's Vertex AI were FedRAMP High and DoD Impact Level 2 (IL2). Anthropic said that this availability laid groundwork toward future IL5 compatibility, which would enable use with more sensitive Department of Defense workloads. IL5 was therefore presented as a later step. For defense contractors and agencies, the announced limit was environments authorized up to IL2, when working with non-controlled unclassified information.